After an August 2026 update, a help desk received tickets from a third-party (3P) deployment of Claude Desktop: at launch, the app asked people to allow a gateway address.

Claude Desktop v1.28929.0 (2026-08-11) added the gateway address, `inferenceGatewayBaseUrl`, to the one-time bootstrap consent prompt. The prompt appears when a bootstrap server (the server that delivers configuration to the app) supplies this address and the bootstrap URL was not set through device management. Each user is asked once at launch, and again if the address later changes. Existing installs asked on their first start of that version. Until the user chooses Allow, the app makes no connection to the gateway.

The administrator can accept the address for everyone in advance by setting `trustBootstrapDelivery` to `true` in the device-management profile or in the local configuration file.